Community Moderators, who enforce the Code of Conduct in the Model Context Protocol (MCP) community, can leave the role in two ways under SEP-2148, the MCP Contributor Ladder created on 2026-01-15 and now Final. Core Maintainers may remove a moderator for failure to uphold moderation standards or for Code of Conduct violations. A moderator may also step down voluntarily, and may do so at any time.